**From agent to MCP server, by way of a signed grant**

Getting an agent from a self-hosted Claude Managed Agents deployment into an MCP server that expects OAuth access tokens takes an exchange. The deployment puts its signature on a JWT and hands it to an OAuth authorization server whose administrator has set up trust in that deployment. An access token comes back, and the MCP server, configured by its owner with metadata and token checks, validates it. The signed JWT in that exchange is called a workload authorization grant.